**Gaps in a trial limited to a few roles**

A solar installer runs a nightly quoting script that calls Claude with an API key. During a limited screening trial, the developer sees none of those calls at the screening server, and nothing from a broadly permissioned operations role.

The company's Claude Enterprise organization uses Inference hooks, which ask an AI security server for allow or deny verdicts, with **Inspect** set to **Only selected roles**. In that setting, requests with no member behind them aren't inspected. API key requests and Claude Tag conversations in Slack are examples.

The operations role gets no special treatment. A custom role whose **Capability access** is **All capabilities** or **All generally available** counts only when selected, so she must add it in the role selector under **Inspect**. She should also confirm that someone set to **Custom roles** holds a selected role; otherwise no member is inspected.